**Troubleshooting: Claude API prompt caching shows no cache reads**

*Symptom.* A request carries a `cache_control` marker, yet later requests do not read from the cache.

*First check.* Look at the `usage` field of each response. Tokens written to the cache appear in `cache_creation_input_tokens`, tokens read from it appear in `cache_read_input_tokens`, and tokens after the marker appear in `input_tokens`. A healthy pair of requests looks like 3,010 written and 0 read, then 0 written and 3,010 read. The causes below concern the prefix, meaning everything from the start of the request through the marked block.

*Both cache numbers are 0.* The prefix may be too short. Every model has a minimum prefix length: 512 tokens on Claude Opus 5.5, and as many as 4,096 tokens on some older models. Below the minimum, Claude still answers the request as usual, only without caching.

*Each customer's request writes again.* Something in the prefix is changing. The cache is read only when the prefix is exactly the same as last time, and any changed text makes the API write a new prefix. One example is a customer's name and recent orders placed at the start of the system prompt, which gives every customer a different prefix. Move those details after the marker, next to the question.

*Reads work in busy periods, but writes return after quiet ones.* The cache has expired. With default settings it lasts five minutes from the start of the most recent request that used it, and every read restarts that period. After a gap of more than five minutes, the next request that uses the prefix writes it to the cache again.